An associate at a private equity fund has a seller's Confidential Information Memorandum (CIM), two offering memorandums and several SEC filings. Her investment committee wants the numbers in one consistent spreadsheet, and each document presents them differently.

The datapack-builder skill is built for this job. It belongs to the Investment Banking plugin in Anthropic's GitHub repository anthropics/financial-services. The skill builds standardized financial data packs for private equity, investment banking and asset management. It extracts financial data from CIMs, offering memorandums, SEC filings, web search or MCP servers, then normalizes and standardizes that data. The result is an Excel workbook ready for investment committee review, with consistent structure, proper formatting and documented assumptions.

She can load the plugin with this command:

```bash
claude --plugin-dir /path/to/investment-banking
```